**`model is required` and `model must be a string` on the Claude apps gateway**

`model is required` and `model must be a string` are the two messages that a Claude apps gateway returns, with status `400`, when a request carries a malformed `model` value. The first means the value is missing or empty, and it requires gateway v2.1.228 or later. The second means the value isn't a string, and it requires gateway v2.1.221 or later. Either way, the request fails at the gateway.